Who last changed a memory is recorded on a memory version: take the memory's `memory_version_id`, which references the version holding its current content, and read that version's `created_by`. When the change happened, and when the memory was first created, are given as RFC 3339 timestamps. These are the `updated_at` and `created_at` attributes on items from the Anthropic Terraform provider's `anthropic_beta_memories` data source.